A wiped memory folder inside a sandbox container should not erase the memories held on the server. In the claude-quickstarts docker-memory demo, such a folder is refilled by a fresh download and the memory store stays intact. The safeguard is a two-part condition: a locally deleted file must remain absent for 30 seconds and then pass a re-check before the server drops it. This rule is how the Python SDK's memory store sync treats local deletes.